**Q: I come from a design background and like white space. Presumably a clean, minimal look is the priority for strip profiles made with Anthropic's skill?**

The priority is the reverse. The fsi-strip-profile skill, found in the investment-banking plugin of anthropics/financial-services, states that "The #1 goal is MAXIMUM information density." Its standard is that a busy executive should understand the entire company story in 30 seconds. To get there, the skill says to fill every quadrant, meaning each of the four content areas of the slide layout, to capacity. If a quadrant looks sparse, the instruction is to add more data to it.